**Q: When I estimate how full the context window is, I add up the visible messages. Claude's hidden reasoning is free space, isn't it?**

No. Claude's thinking counts against the context window, so a total based only on visible text leaves something out. A response shows a summary of the thinking or nothing, while output tokens count the full thinking. Read `usage.output_tokens_details.thinking_tokens` to see the share of output tokens that went to thinking.

Across several turns there is a second variable: which thinking blocks from earlier turns are kept depends on the Claude model. An estimate tuned on one model may not carry over to another, so redo it when you change models. Don't edit or reorder thinking blocks, or drop one from a run of blocks, to save room. The Claude API rejects that with a 400 `invalid_request_error`.